# Attributing API spend to a Claude Code plugin

API spend can be tied to a plugin in Claude Code telemetry whenever the skill or subagent currently active comes from that plugin. For plugins whose names are redacted (those not built in and not from official-tier marketplaces), the plugin label reads `third-party` or the real name unless `OTEL_LOG_TOOL_DETAILS=1` is set, which yields the real name; the marketplace label is missing whether or not the variable is set. These labels are the `plugin.name` and `marketplace.name` attributes on the OpenTelemetry cost counter.